Each decision in a weather-data startup's admin log should link to a detail page about the connector involved. The developer takes `mcp_server_id` from an `admin_connector_request_resolved` event in the Compliance API's Activity Feed and drops it into `GET /v1/organizations/connectors/{connector_id}`. The links don't line up with the Claude Enterprise organization's connectors.

That path expects a connector's `id`, and `mcp_server_id` on this activity is something else. It identifies the directory connector that the request was for. The matching side is request and block data, where `{directory_connector_id}` is the `directory_connector.id`, as in `GET /v1/organizations/connector_requests/{directory_connector_id}`. The log should also tolerate misses, because for a decision made in claude.ai the value can be an older identifier.

These paths belong to the Admin API's Connectors API. It is in beta for Claude Enterprise, needs `anthropic-beta: ce-connectors-2026-09-16`, and isn't available with HIPAA readiness enabled.